**Worked example: finding a slow step in a multiagent session**

Tomás runs a multiagent Claude Managed Agents session, in which the agent that the session runs delegates work to other agents. It is taking longer than he expected. He gets the session's ID from `ant beta:sessions list` (the create response and the Claude Console show it too) and connects the `ant` CLI with detail enabled:

```bash
ant beta:sessions connect sesn_011CZkZAtmR3yMPDzynEDxu7 -v
```

The `-v` flag, short for `--verbose`, displays tool inputs and results, token usage, and status events from the outset; Ctrl+O would hide or reveal them later. The status bar says that the session is running, which rules out its being idle or waiting for his approval. Each tool call is listed with how long it took and how it ended. He presses Page Up to read earlier calls, which pauses live following, and then End to catch up.

No call in view explains the delay. He can read the message that handed a task to a delegated agent, but the terminal view tracks only the primary thread. That thread includes the exchanges between the session's agent and its delegates. To follow every thread, he needs the browser viewer:

```bash
ant beta:sessions connect sesn_011CZkZAtmR3yMPDzynEDxu7 --web
```

The CLI starts a server on `127.0.0.1`, prints a URL and opens the Console's session viewer in his browser. He can message or interrupt the agent and allow or deny tool calls there too, and the server stays up until he presses Ctrl+C. A session already `terminated` or deleted would have appeared read-only in the terminal view.